**We have two Anthropic organizations that share one AWS account. Can both of them link it?**

They can't. A linked cloud account (an AWS account, Google Cloud project, or Azure subscription that an organization has proved it administers) can be linked to only one organization at a time. Decide before you link which organization's approved programs should apply in the account.

Changing your mind later isn't self-serve. Only Anthropic can unlink an account or move it to another organization, so you can't switch the AWS account between your two organizations yourself.